`anthropic.plan`, `anthropic.seat_type`, `anthropic.provider` and `anthropic.custom_base_url` are four attributes that Claude Code 2.1.317 added to its OTel (OpenTelemetry) output. They were added across all three kinds of telemetry that the changelog names for this change: metrics, events and spans.

```
anthropic.plan
anthropic.seat_type
anthropic.provider
anthropic.custom_base_url
```